The `tres-recon-gaps` skill is one of the skills in the TRES Finance plugin, the official TRES Finance plugin for Claude Code. That plugin covers blockchain accounting workflows, ledger management and transaction analysis, and it is kept in the `anthropics/claude-plugins-community` repository on GitHub. Within it, `tres-recon-gaps` queries, displays and resolves reconciliation gaps, meaning differences between a ledger's calculated balance and the on-chain balance. The skill declares its dependency in its frontmatter:

```yaml
name: tres-recon-gaps
compatibility: "Requires TRES Finance MCP connector"
```